Dr. Marwan Sherri, Data Scientist at AES, pointed to attention to detail when commenting on the 10-20% improvement in the company's audit accuracy with its Claude-powered agents. "These agents can't make mistakes due to their focus on details," he said. Anthropic's case study on AES says that this accuracy contributes to the energy company's core value of safety, ensuring reliable protection for employees and assets.